# Anthropic's Side, Your Side: A Responsibility Table for New Managed Agents Developers

Developers joining a project on Claude Managed Agents (beta, header `managed-agents-2026-04-01`) need to know which parts Anthropic operates, which parts they configure, and which parts they must secure without help from the platform.

| Part | Location | Your job |
| --- | --- | --- |
| Agent loop | Anthropic's servers | Set the tool set, permission policies, and budget |
| `bash` and file tools | The sandbox | Set environment networking, the tool set, and permission policies |
| `web_search`, `web_fetch`, session history | Anthropic's servers | Configure their separate limits |
| Custom tools | Your application | Write and enforce the checks in your code |
| API keys for outside services | Issued by those services | Narrow each key's permissions at the issuer |

Two rows deserve a closer reading.

**Custom tools.** A custom tool executes in your application, so Anthropic's servers are not the place where it does its work. Attaching a permission policy restricts the tool only when your code acts on the outcome of each call. Custom tools also fall outside what the Managed Agents security settings protect, and so do your MCP servers and any self-hosted infrastructure.

**Keys.** None of the Managed Agents security settings changes what a key is authorized to do. Suppose an agent is tricked into running a script. That script might ship the agent's key to an outside host, or it might use the key to read the orders of every customer. How much the key can read is decided by the service that issued it, so reduce its permissions there.

The tool set and permission policies appear in both of the first two rows. The budget belongs to the agent loop row, and environment networking belongs to the `bash` and file tools row.